A marketing director named Tomás is planning a quarter's campaigns with six colleagues. He wants the whole group and an AI working in one place, and he is unsure who would decide direction and who would do the legwork.

Anthropic addresses this in "Building effective human-agent teams" (June 24, 2026). According to the article, tools like Claude Tag let humans and agents work together in the same workspace, collaborating on goals that the team shares instead of one person's individual tasks. Anthropic compares the result to a multiplayer game and splits the work this way: "teams of humans setting the strategy, and Claude executing the work." Under that model, Tomás and his colleagues would choose the campaign strategy, and Claude would carry out the work in the workspace they all share.